Claude excels at applying underlying rules when ticket classes are defined by conditions rather than by examples. This matters when classification rules rest on semantic understanding, meaning that the category depends on what the ticket means. Traditional machine learning approaches often rely on bag-of-words models or simple pattern matching. Rules based on meaning are one of the indicators for picking Claude over those methods in support ticket routing.